**Q: My plan is to call the Anthropic API straight from my front-end JavaScript and skip the backend. It's only a small Claude app, so that should be fine, right?**

No. Requests to the Anthropic API should never be made directly from client-side code, meaning code that runs in the user's web or mobile app. Each request needs a secret API key for authentication. If that key sits in client code, it becomes a serious security vulnerability, because anyone could extract it and make unauthorized requests with it. Have your app send its requests to a server that you control instead. That server stores the key securely and is the part of your system that talks to the Anthropic API.